**Q: When did Claude Haiku 3.5 start handling images? I thought that shipped alongside some bigger launch.**

It did. Vision support for Claude Haiku 3.5, which enabled the model to analyze images, was added on February 24, 2025, the day Anthropic launched Claude Sonnet 3.7.

Claude Sonnet 3.7 was the headline of that release. It was one model with two ways of working: it could produce near-instant responses, or it could show its extended thinking step by step. Anthropic described it then as its most intelligent model yet. The February 24 release also included a token-efficient tool use implementation, which improved overall performance when using tools with Claude.